**Q: Which OpenShell version should I install for Anthropic's self-hosted sandbox demo, and how do I know it worked?**

Install 0.1.2, the release that the OpenShell demo in anthropics/claude-quickstarts was tested with. The 0.0.x releases have a different CLI.

```sh
curl -LsSf https://raw.githubusercontent.com/NVIDIA/OpenShell/v0.1.2/install.sh | OPENSHELL_VERSION=v0.1.2 sh
openshell status     # expect "Status: Connected"
```

A working install shows "Status: Connected". The installer adds a system package, using `sudo` on Linux and Homebrew on macOS. It also starts the gateway, which is the local service that creates sandboxes and keeps their policies and logs.